**Which fields in the hillclimb `_state.json` are required?**

*Minimal `_state.json` for `/claude-api hillclimb`? Also, mine says the best round is 0. Is that a bug?*

Only the split ids are required: `train_ids` and `test_ids`, which assign your eval cases to the train and test sets. For example:

```json
{ "train_ids": ["case_01", "case_02"], "test_ids": ["case_03"] }
```

Everything else in this state and report-config file is optional. Add `metrics` or `perf_fields` when you want to override what the report infers from the data.

The zero is valid. `best.round` is 0-indexed and 0 stands for the baseline, the run of your Claude app before any round's change.